Clicking through the menus of a desktop drawing program and filling in a form on a website are different jobs for Claude, and each has a matching tool on Claude Platform. Navigating, reading and interacting with webpages in your own browser environment is what the browser use tool does. Screenshot, mouse and keyboard control over a desktop environment is provided by the computer use tool.